Enterprise Frontier Safeguards (EFS), Anthropic's beta Zero Data Retention offering, works at the workspace level on Claude Platform. Once enabled, it applies to every request to every model in that workspace, including models that don't require data retention. A single workspace can't use EFS for some models and skip it for others. To put only part of the traffic under EFS, use separate workspaces and select the workspace by API key or workspace ID.